A site reliability engineer is building dashboard filters for a product that uses both the Messages API and Managed Agents, and her search for spans containing "beta" returns nothing. The naming rule for `anthropic` SDK OpenTelemetry request spans explains it. The name is `anthropic.` followed by the API method with dots, with `beta` removed.

| Python call | Span name |
|---|---|
| `client.messages.create()` | `anthropic.messages.create` |
| `client.beta.sessions.events.send()` | `anthropic.sessions.events.send` |

To chart events sent to Managed Agents sessions, she filters on `anthropic.sessions.events.send`. Span names are the same across the official SDKs, so one filter also covers her team's services in other languages. SDK tracing is itself in beta, and span names and attributes can change between versions.